**Q: I figured I'd flip our workspace's geo setting to US once and be done. Why can't I edit it on Claude Models on Google Cloud (Anthropic managed)?**

Workspace geo settings are read-only on this Anthropic-operated platform, so there is no workspace switch to flip. Data residency is controlled per request through the `inference_geo` parameter, whose default is `"global"`. For US-only inference, each request has to carry:

```json
{
  "inference_geo": "us"
}
```

A request that omits the field falls back to `"global"`, so set it in the shared code that builds your requests. Budget for the change as well: `"us"` inference costs 1.1x the price.